Rules for Auto mode gained their own managed setting in Claude Desktop on 2026-11-19, with version 6.28899.2. The rules are grouped in a single object: string lists named `allow`, `soft_deny`, `hard_deny` and `environment`, alongside a boolean flag named `classifyAllShell`. A JSON configuration, whether a local file or served by Bootstrap, places that object at `workspace.autoModeRules`:

```json
{
  "workspace": {
    "autoModeRules": {
      "hard_deny": ["<string>"],
      "classifyAllShell": "<boolean>"
    }
  }
}
```

On plist or registry deployments through MDM, the same object goes by the key `autoModeRules`.